**Putting a User into an RBAC Group with the Claude API**

An organization that wants to place a User in one of its RBAC Groups through the Claude API should first consider where the group came from. Groups with source type `"scim"` are provisioned by an identity provider, and the API cannot change who belongs to them. The request that adds a User is a POST to the group's members path, with the group's ID filling `{rbac_group_id}`:

```
POST /v1/organizations/rbac_groups/{rbac_group_id}/members
```

This organization endpoint is called Add RBAC Group Member.